A board member at a youth literacy charity emails Devon, who manages the charity's Claude account: "What happens to our information in this tool, and what are staff allowed to do with it?" Devon has only verbal assurances to offer.

Claude Academy's nonprofit tutorial on data handling and AI use policy, written for Team plans with callouts where Enterprise differs, is built to leave him with three results. First, a written answer to "how is my data used by Claude?", linked to public pages that the executive director, board or legal counsel can check themselves. Second, a one-page AI use policy, signed by leadership, that gives staff clear guardrails. Third, every staff member invited to the organization's Claude account and told what the policy allows and what it doesn't. With that last step, AI use shifts from personal accounts to the account Devon governs.